A warehouse systems developer has written a small server that answers stock questions, and it lives on the company's internal network. She wants Claude to call it, but the network team will not open a port in the firewall or give the machine a public address.

The mcp-tunnels plugin fits her case. Anthropic is its author, and it sits in the `anthropics/claude-plugins-official` repository on GitHub, in the `plugins` folder that holds plugins Anthropic develops and maintains. It connects Claude to an MCP server running inside a private network through an Anthropic MCP tunnel.

The tunnel works because traffic flows over an outbound-only connection: her side makes the connection out, and nothing has to reach in. As a result she needs no inbound ports, no public exposure of the server, and no IP allowlisting on the origin, the machine that hosts her server.